**I'm new to Anthropic's Commercial Counsel plugin and a vendor just sent me a contract. How do I hand it over? Does it have to be a file?**

A file is only one of four options. The `/commercial-legal:review` skill, from the claude-for-legal repository, accepts a file path, a Drive link, an ID from a CLM (contract lifecycle management) system, or pasted text:

```
/commercial-legal:review vendor-msa.pdf
```

```
/commercial-legal:review https://drive.google.com/file/d/ABC123
```

If you supply nothing, the skill tells Claude to ask you for the agreement. The skill is also meant to be used when you attach an inbound agreement for review or say something like "review this contract", "check this MSA", "is this NDA okay" or "look at this SaaS agreement".